**Q: After my report pack comes through, will Claude suggest what to do next?**

Only on an interactive run, never a scheduled one. The report-pack skill in Anthropic's Small Business plugin then tells Claude to close with one line on what was delivered, followed by the most relevant next step and at most two others, for a maximum of three offers. An offer the owner declined that session is not repeated. The mapped offers are:

- "cash forecast" runs `cash-flow-snapshot`, if the pack raised a cash question.
- "who owes me money" runs `invoice-chase`, if the business-pulse snapshot flagged overdue AR (accounts receivable).
- "build me a report" runs `report-builder`, to change what the pack tracks.